A tech presentation, an architecture portfolio, a design showcase, a modern business proposal or a piece of data visualization each falls within the recommended uses of one theme in Anthropic's theme-factory skill: Modern Minimalist. That recommendation comes from the theme's own file in the anthropics/skills repository on GitHub, which also describes Modern Minimalist as clean and contemporary, with a grayscale palette.